**Briefing: the webinar "Claude in Microsoft Foundry: control the cost, prove the value"**

**Event.** Anthropic listed a one-hour technical webinar called "Claude in Microsoft Foundry: control the cost, prove the value," scheduled for November 12, 2026, from 10:00 to 11:00 AM PT.

**Speakers.** The listing named one presenter from Anthropic and two from Microsoft. Amanda Wong works in Applied AI at Anthropic. Aurora Santiago-Moore is Director of Worldwide Business Strategy, Azure Digital & Application Innovation at Microsoft. Alex Vieira is an Applied AI Global Black Belt at Microsoft.

**Background.** Anthropic's description of the event says that adoption of Claude in Microsoft Foundry is moving from pilots to production across entire organizations. It says that leaders in those organizations want three things answered: who is using Claude, what it costs, and how it is paying off. The session was presented as answering all three questions.

**Structure.** The planned order ran from the individual request to the wider picture of spending. The session was to open with the choices a team can make on each Claude API call to bring cost down. After that, it was to show how Microsoft Foundry and Claude work together so that spend stays, in Anthropic's words, "visible, predictable, and under your control."